**Wrike plugin for Claude: tools that create and change items**

The Wrike plugin for Claude includes four tools for creating and changing items in Wrike:

```
create_project_folder_item
create_task_item
update_items
add_attachments_to_item
```

Going by their names, the first creates a project or folder item and the second creates a task item. The third updates items, and the last adds attachments to an item. All four appear among the 24 tools on the plugin's Claude marketplace listing.